Output from an MCP server's tool needs translating before Claude can receive it, because the Model Context Protocol and Anthropic's Messages API each define their own content blocks. The client sits between the two: it walks through the MCP blocks, builds Anthropic blocks from them, and places those in the `tool_result` it sends to Claude. In the MCP Python SDK (2.4.0 or higher) the object being translated is a `CallToolResult`, and the converter in the Python "Build an MCP client" tutorial is `tool_result_content`.

```python
result = await self.client.call_tool(tool_use.name, tool_use.input)
content = tool_result_content(result)  # list[dict] of Anthropic content blocks
```